The Group mappings tab in the Claude for Government organization admin portal, where owners map directory groups to seat tiers and roles, shows in the navigation only if automatic directory provisioning has been set up for the tenant. A missing tab means that the tenant administrator has not connected a directory. If no groups have appeared at all, the tenant administrator needs to assign groups to the Claude for Government application in the identity provider and then run a provisioning sync before anything can be mapped.